**Headers that stay the same across platforms when creating a memory**

Porting a Create a Memory call to Google Cloud (Anthropic managed) changes the URL and the credential, but the version and beta headers carry over unchanged. Anthropic's curl examples for this beta Claude API endpoint on the direct Claude API, on Claude Platform on AWS and on Google Cloud (Anthropic managed) all use one API version date and one beta name. The Google Cloud request marks its body with `Content-Type: application/json` and then sends these two lines:

```
anthropic-version: 2026-10-21
anthropic-beta: agent-memory-2026-07-22
```